**Q: I assumed authentication was the only access control for Claude in Microsoft Foundry. Is there any way to limit access at the network level too?**

There is. To restrict network access, you can add your Foundry resource to a private network, meaning an Azure Virtual Network. The thing you add is the resource: the level of the Foundry hierarchy that contains your security and billing configuration and holds your Claude deployments, which are the model instances you call through the API.

This is an optional step when provisioning the resource. Microsoft's instructions for it are at https://learn.microsoft.com/en-us/azure/foundry/how-to/configure-private-link. Network restriction is a separate matter from authentication, for which Claude in Microsoft Foundry supports API keys and Microsoft Entra ID tokens.